**Cache ledger: following four requests of a time-stamped agent**

Anthropic priced its Claude Opus 5.5 elapsed-time experiments under one rule: list prices, model tokens only, a cache breakpoint at the end of each request, and the 5-minute cache lifetime. The ledger applies that rule to an invented attempt on the Claude API. A *stamp* is the elapsed time in whole seconds, in the format `[elapsed 252s]`, placed at the end of the newest `user` message before every request.

| Request | Stamp | Where the stamp sits | Read from cache | Written |
| --- | --- | --- | --- | --- |
| 1 | `[elapsed 0s]` | Own text block following the task | Nothing | Whole prompt |
| 2 | `[elapsed 40s]` | End of last tool result's text | Request 1's prompt | The rest |
| 3 | `[elapsed 95s]` | End of last tool result's text | Request 2's prompt | The rest |
| 4 | `[elapsed 460s]` | End of last tool result's text | Nothing | Whole prompt |

Request 1 writes everything because it opens the attempt. Request 4 follows a slow tool run and begins 365 seconds after request 3, which is past 5 minutes, so the entire prompt is written again. The harness's tools added no charges in this accounting.

In rows 2 through 4 a blank line separates the tool output from the stamp. If a message holds several tool results, only the final one is stamped.

Rows 2 and 3 get cache reads even though the clock value differs each time. The new stamp lands in the newest message, earlier stamps remain where they were written, and the system prompt stays the same throughout. Request 3 therefore still contains `[elapsed 0s]` and `[elapsed 40s]` at their original positions, and its prefix matches what request 2 cached.